`MessageCreateParams` describes a streaming request in the Claude API C# SDK and is the argument to `client.Messages.CreateStreaming`. The example sets `Model` to `"claude-opus-5-6"`, sets `MaxTokens` to `64000`, and fills `Messages` with one `UserMessageParam` whose `Content` is the prompt text `"Write a haiku"`.

```csharp
var parameters = new MessageCreateParams
{
    Model = "claude-opus-5-6",
    MaxTokens = 64000,
    Messages = [new UserMessageParam { Content = "Write a haiku" }]
};

Message message = await client.Messages.CreateStreaming(parameters).Aggregate();
```